Which leftover eval failures still justify another content round once tuning of a Claude-powered app has stalled? The ones where the needed fact never reached the model because the tuned artifact lacks it. Such a case can be recognized by a transcript in which the model searches for the information or falls back on a guess. Supplying missing content is what the analyze -> apply -> run loop does, so iteration continues on these cases. The `/claude-api hillclimb` categorization files them under artifact gap.